`thinking` should be left out of the request when an OpenAI SDK calls Claude 5 and later models or Claude Mythos Preview through the Claude API's OpenAI SDK compatibility layer. Those models have thinking on by default. The Python request below goes to `claude-opus-5-6` and carries no such field.

```python
import os

from openai import OpenAI

client = OpenAI(
    api_key=os.environ.get("ANTHROPIC_API_KEY"),
    base_url="https://api.anthropic.com/v1/",
)

response = client.chat.completions.create(
    model="claude-opus-5-6",
    messages=[{"role": "user", "content": "Who are you?"}],
)
```

Other Claude models follow a different rule and need the field set explicitly to use thinking.